# Worked example: resuming MCP Events after a week offline

A host uses the MCP Events extension (SEP-3415, created 2026-10-05, status Final) to watch an event type that supports replay. It was switched off for a week and still holds its persisted cursor, the opaque server-issued string marking its last position in the stream.

**Option 1: send `cursor: null`.** That means "start from now" in every mode. The host gets a fresh cursor and no history at all. Adding `maxAgeMs` changes nothing here, because it is ignored when `cursor` is `null`, and also for event types without replay.

**Option 2: send the old cursor with a bound.** Poll, push and webhook all accept the optional integer `maxAgeMs`, in milliseconds. The host passes its cursor together with `maxAgeMs: 300000`. Replay starts at the later of the cursor and `now − maxAgeMs`. The cursor is a week old, so the floor wins and the host receives at most the last five minutes.

**What the server does.** If its upstream offers time-addressed reads, such as Gmail `after:`, Slack `oldest=` or Kafka `offsetsForTimes`, it SHOULD seek straight to the floor. Otherwise it MAY replay from the cursor and discard events whose `timestamp` predates the floor. Scanning a whole week might be prohibitively expensive, in which case it MAY reset to now and return `truncated: true`.

**What the host sees.** Since the floor moved past the cursor, the server SHOULD put `truncated: true` on the first response: the poll result, `notifications/events/active` or the webhook subscribe response. The flag tells the host that older events were skipped. It can also come from a server's own replay ceiling, which is permitted independently of `maxAgeMs` and MUST be signalled this way.